**Q: I'm new to Python and to Claude. What does the basic call look like in the Cookbook's JSON recipe, and how do I get the actual text back?**

The Claude Cookbook "JSON mode" recipe (March 3, 2024) uses the Anthropic Python SDK, installed with `pip install anthropic`. It creates a client, sends a messages list, and reads `.text` from the first item in `content`:

```python
from anthropic import Anthropic

client = Anthropic()
MODEL_NAME = "claude-haiku-4-5"

message = (
    client.messages.create(
        model=MODEL_NAME,
        max_tokens=1024,
        messages=[
            {
                "role": "user",
                "content": "Give me a JSON dict with names of famous athletes & their sports.",
            },
        ],
    )
    .content[0]
    .text
)
print(message)
```

`claude-haiku-4-5` is a legacy model. The recipe picks it because other examples use assistant-message prefill, which current models such as Claude Haiku 5.5 reject with a 400.